Every failed lookup in Helen's admin tool shows the same message, "request failed (400)", and the help desk cannot tell one problem from another. She has been branching on the HTTP status alone.

Helen's tool calls the Claude API's List RBAC Role Permissions endpoint, `GET /v1/organizations/rbac_roles/{rbac_role_id}/permissions`, a beta endpoint of the RBAC Roles API, which is available to Claude Enterprise organizations only. The endpoint reports specific codes in the response body at `error.details.error_code`:

- `organization_type_not_supported`, HTTP status 400
- `parent_organization_required`, HTTP status 400
- `rbac_role_not_found`, HTTP status 404

Two of these share status 400, so the status cannot distinguish them. Helen changes her handler to read `error.details.error_code` and display it. She keeps a fallback branch as well, since the endpoint can also return the API's general HTTP errors.